**Q: My architecture draft puts promptable EFS traffic in one external organization and non-promptable EFS traffic in another. That split is mandatory, right?**

It isn't. The organization rule for Enterprise Frontier Safeguards (EFS) applies to both kinds of offering, but what it separates is your end customers (the customers you offer EFS to) from your internal use. Promptable and non-promptable offerings can share one external organization.

The same holds where a different unit replaces the external organization. On Claude Models on Google Cloud (Google managed), both kinds can share the separate project. On Amazon Bedrock, both kinds can share the separate account.

Sharing stops at user profiles, though: a promptable offering's traffic must never be sent under a shared user profile.